The hiring-screener skill in Anthropic's Small Business plugin has Claude push the business owner to state weighting trade-offs explicitly, on the grounds that the owner is making them either way. It suggests asking directly: "If one candidate has five years of commercial rooftop work and no supervisory experience, and another has two years plus three years leading a crew — who do you want in the room?" The skill's reference says the answer sets the rubric's weights faster than any abstract discussion.